Anthropic support is the contact for Claude Code problems that lie with your account rather than with the install. Examples include a login loop, a subscription that isn't recognized, and a disabled organization. The steps for reaching the support team are in the article "How to get support" at https://support.claude.com/en/articles/9015913-how-to-get-support.